The Pricing page of the Claude Platform documentation, at https://platform.claude.com/docs/en/about-claude/pricing, holds the full price list. Batch discounts are part of that list, as are prompt caching rates. A developer who knows that Claude Mythos 5 costs $10 per million input tokens and $50 per million output tokens can turn to the Pricing page for the complete set of prices.